**Q: I'm new to Zoom development and want my Linux app to turn session audio into text and work out who said what. Does the Zoom plugin for Claude point to a pattern for that?**

Yes. The partner-built Zoom plugin for Claude, in Anthropic's `knowledge-work-plugins` GitHub repository, includes a Linux Video SDK example titled "Raw Audio Capture (Linux)". It says to use raw audio capture when an integration needs transcription (converting speech to text), diarization (separating audio by speaker) or audio analytics. Your two goals match the first two cases.

The example presents the pattern as "a minimal starting point for audio capture and downstream analysis", meaning the processing that happens after the audio is captured. Its file is `partner-built/zoom-plugin/skills/video-sdk/linux/examples/raw-audio-capture.md`.